New charges for reads, writes, and key usage have shown up on the cloud bill of a company that sells a contract-template drafting tool. The developer expected to see a storage fee on the Anthropic invoice, finds none there, and wonders whether something is misconfigured.

Nothing in that pattern is wrong. The team recently connected customer-owned storage, the part of Enterprise Frontier Safeguards (EFS, in beta) that keeps workspace data in an Amazon S3 or Google Cloud Storage bucket in your own account. Anthropic doesn't charge for customer-owned storage. Your cloud provider does bill you, and it bills for:

- storage
- reads
- writes
- key operations
- any applicable network transfer

The key operations relate to the encryption key that you create to encrypt the bucket. The developer tracks these costs in the cloud provider's billing, under the account that holds the bucket and key.